Limitation of liability protections favor different parties, which is one example of why a reviewer's analysis changes fundamentally depending on the side the user is on. Likewise, which clauses are most material depends on the kind of contract at hand, be it SaaS, professional services, a license, a partnership, procurement or something else. Both points are claims of the review-contract skill in Anthropic's Legal Productivity Plugin, which has Claude identify the contract type and the user's side at the start of its clause analysis.